# Push, merge or force push: what the review crew remembers

An author updating a branch reviewed by the pull request review crew (`pr-review-crew/` in anthropics/claude-quickstarts) can predict what carries over. The crew's memory is the artifact `crew-report`, saved by each run for 30 days and named by the mark, the check run that records the last fully reviewed head. The next run handles that report as untrusted, since the job that wrote it ran the pull request's code. It verifies each file's size and each finding's name, path and patch, and keeps the earlier tests inside the sandbox.

**If you push normally,** findings keep their names, proven or not: B2 remains B2 and the next is B3. The bug hunting agent hears what is already filed and looks for new bugs. The approval count cannot drop, and the earlier report may only add findings.

**If you merge into the branch,** everything is reviewed again and the names are kept.

**If you force-push,** everything is reviewed again, and names survive only when an earlier commit that the crew marked is still in the pull request. Rewriting every marked commit loses them and the crew starts over. The approval count also restarts, so an author can get fresh reviews until a run comes back clean, a gap that the crew's hard gate leaves open.

**If the report is older than 30 days,** the whole pull request is reviewed, as on a first run.

An earlier fix stays on offer at no model cost when it applies, passes, and was neither failed nor objected to in its earlier review. The comment says it was carried, its tests ran again and it was not reviewed again, though any new fixes are reviewed together with carried ones. A fix that stops applying or passing goes back to the patcher agent. Fixes to one file are checked in their original order, each on top of the last.